**Q: Bigger patch, bigger gain? I've been padding each round's diff so my Claude app's eval registers it.**

No. Eval hill-climbing (repeatedly changing an app and rerunning a fixed eval) measures a change by its effect, not by its diff length. One missing fact, a new tool or a different `effort` setting can be the whole fix.

What a round needs is an effect larger than the eval's noise floor, the chance variation in score between runs, and extra lines don't provide that on their own. Aim at the root of the failure behavior and let the patch be whatever size the fix requires. If no single behavior loses enough score to clear the floor, treat that as a stall instead of inflating the change.